**Code patterns that a preserved thinking scan flags**

A prompt builder that reads the clock or environment can change what the Claude API already received. So can slicing the messages array, mutating tools after session start, rebuilding the opening message from state, or trimming tool results later. Stripping reminder tags by regex, filtering thinking blocks, converting through the app's own message model, capping media and re-signing URLs belong in the same group. On models with preserved thinking, including Claude Mythos 5.1 and Sonnet 5.5+, a `thinking` block stays valid only while the conversation before it matches. All of these patterns are search targets of `prefix_diff.py` when it runs with `--scan`.